Ingrid maintains firmware in a Bitbucket repository and hasn't updated her tools in a while. She wanted her pull request opened and followed for her, but was told that the follow-up would be stopped.

The message was `Claude Code's sandbox would stop the watch`. The `/ship` command could print it on GitLab, Bitbucket, or Azure DevOps in Claude Code versions before v2.1.352. `/ship` opens a pull request or merge request, and a watch is Claude's ongoing work on that request from the session. One example of a cause is that the sandbox is on while the session isn't in auto mode.

What Ingrid does depends on her mode. If she isn't in auto mode, she switches to auto mode and runs `/ship` again. If she is already in auto mode, she pushes the branch herself and follows its checks and comments on Bitbucket.